Temperature and prefilled assistant messages are among the settings taught in the later lessons of the Claude Academy course "Claude with Google Cloud's Vertex AI", and newer Claude models and newer package versions reject them. For that reason the course asks learners not to upgrade either one partway through. It holds the Anthropic Python SDK below version 1, installed in a Jupyter notebook with `%pip install "anthropic[vertex]<1"`, and it fixes the Vertex AI model at `claude-haiku-4-5@20251001`.